"It never failed for us on Claude Fable 5.1," says the author of a novel-outlining tool that rewrites earlier chapter summaries in place each turn. The tool is about to move to Claude Mythos 5.2.

That record does not carry over. Rewriting earlier content fails the prefix check, which tests whether the conversation before each replayed thinking block (stored reasoning) is unchanged. On Claude Fable 5.1, a 400 is possible but not certain. On Claude Fable 5.2 and Claude Mythos 5.2, the check is enforced for every account, so an edited history returns a 400 unless the request sets `prefix_mismatch_behavior` to `"drop_block"`.

The record-only mode, where an unset field yields `thinking_mismatch_allowed` entries, does not exist on those two models. The author can append revised summaries as new messages, or set `"drop_block"` and accept that affected blocks are dropped as `prefix_binding_mismatch`.